A site owner may want to block Anthropic's crawlers and fetchers while still letting users send a Claude product such as Claude Duet to complete tasks through an Anthropic-hosted browser, or the reverse. Either combination is possible, because the two decisions do not depend on each other. Preferences for robots such as ClaudeBot, Claude-User, and Claude-SearchBot are handled apart from the rules for agentic browser traffic, which carries the Claude-Agent token.